Priya leads a small team that has been asked to build a custom video app for Mac users, and she wants to see what kinds of desktop products such an app usually becomes before she writes a proposal. The Zoom plugin, a partner-built Claude plugin in the anthropics/knowledge-work-plugins GitHub repository, has a list she can start from. Its Video SDK reference for macOS names five high-level scenarios: a pro desktop collaboration client, a broadcast control workstation, a support command center, creative studio review rooms, and internal operations and runbooks. Each comes with a short description of its features. The file is at `partner-built/zoom-plugin/skills/video-sdk/macos/scenarios/high-level-scenarios.md`. Priya can compare her requirements with the five descriptions and pick the closest one as the outline for her proposal.